Suppose Claude called your `run_command` tool and the `web_search` server tool in parallel, and the search has not run yet. If your reply to the Claude Messages API puts a text block behind the `tool_result`, that text closes the turn with the search unexecuted. The request is rejected as a 400 `invalid_request_error` containing ``was found without a corresponding `web_search_tool_result` block``. Expect different names in the message when another server tool is the one waiting. Under programmatic tool calling, where code in the `code_execution` tool issues the calls, content after the results produces `only tool_result blocks are allowed` instead.